`stop_reason: "refusal"` means that Claude declined to respond to a Messages API request. It arrives in a successful response, not as an error. The recommended handling has two parts: read the response's `stop_details` field, and retry on a fallback model. If the request enabled Resumable Messages, which are in beta, the application follows that feature's handling for refusals in place of these steps.